New to the Model Context Protocol (MCP) community, Beatriz has been piecing together how groups operate from old chat threads and secondhand explanations. She wants one place that lays out the shared rules, and she would also like to find the file behind it in case she spots a typo.

SEP-2149 (MCP Group Governance and Charter Template, created 2025-01-15, Final) names both. Its governance rules, Part 1 of the SEP, define the requirements that all Working Groups and Interest Groups must follow, with lighter expectations for Interest Groups where appropriate. In the SEP's reference implementation, they were published as the Working and Interest Groups page on modelcontextprotocol.io, from this file:

```
docs/community/working-interest-groups.mdx
```

Beatriz can read the page on the site and look at that path for the text behind it. The location reflects the design as accepted, since the SEP does not track later changes.